**`ResultError` and its fields**

`ResultError` is raised by the Claude Agent SDK for Python when the Claude Code CLI reported a terminal error result and exited. The same result is also yielded as the final `ResultMessage`. This subclass of `ProcessError` carries five structured fields: `subtype`, `terminal_reason`, `api_error_status`, `result` and `errors`.

```python
from claude_agent_sdk import query, ResultError

try:
    async for message in query(prompt="Hello"):
        pass
except ResultError as e:
    print(f"Run failed: {e.subtype=} {e.terminal_reason=} {e.api_error_status=}")
    print(e.result or e.errors)
```